A developer at a property-management firm expects that tenants may tap links to files, such as a move-in checklist, while chatting with the Zoom Virtual Agent in the firm's iPhone app. She asks whether saving files from the embedded page needs attention of its own.

It may. The `virtual-agent/ios` skill in the partner-built Zoom plugin, published in Anthropic's knowledge-work-plugins repository, lists this among its hard guardrails: "Handle iOS 14.5+ download behavior where needed."

Two conditions are built into that line. It concerns download behavior on iOS 14.5 and later, and it applies where needed rather than to every integration. Since her tenants may download files from the agent's `WKWebView`, her app is a case where it is needed, and handling iOS 14.5+ downloads belongs on her release checklist.